Priya runs platform engineering at a logistics company. Her team already has a rule that lets build jobs obtain Claude API access through token exchange, and a new analytics workspace now needs the same arrangement. She wonders whether she has to define a second, identical rule.

The existing rule can be switched on for the new workspace. The Claude API's Add Federation Rule Workspace endpoint, part of the beta organization API, enables a workload identity federation rule for a workspace:

```
POST /v1/organizations/federation_rules/{federation_rule_id}/workspaces
```

Priya puts her rule's ID in the path and names the analytics workspace in the body as `workspace_id`. She authenticates with an OAuth access token carrying the `org:admin` scope, since Admin API keys are not accepted for this call.